The first item in an assistant response is not always reply text. On a Claude Messages API request that has threshold compaction enabled (edit `compact_20260112`, beta `compact-2026-01-12`) and reaches its token trigger, a summary of the conversation leads the content list. Regular content such as `text` follows it when `pause_after_compaction` is off. That leading item is the `compaction` block, and it has this shape:

```json
{"type": "compaction", "content": "Summary of the conversation: ..."}
```